A file that has already been uploaded can be handed to Claude as a document by its ID. Rust code using the beta Anthropic Rust SDK could also build images and documents from bytes, from a URL or from base64 data, but for an upload with the ID `file_abc123` the reference is one expression:

```rust
DocumentBlockParam::from_file_id("file_abc123")
```

Placed in the block array of `MessageParam::user()`, it gets `.into()`. The constructor is `from_file_id()` on `DocumentBlockParam`.